**`client.Organization.Federation.Issuers.Archive` (Go)**

`client.Organization.Federation.Issuers.Archive` archives a federation issuer. The Anthropic Go SDK (anthropic-sdk-go) provides it on the `Issuers` group, which has no Delete method. It accepts a context and the `federationIssuerID` string, sends POST /v1/organizations/federation_issuers/{federation_issuer_id}/archive, and returns `*anthropic.FederationIssuer` along with an `error`. No params value is passed to it.

```go
// client is the SDK client, ctx is a context.Context,
// federationIssuerID is a string
issuer, err := client.Organization.Federation.Issuers.Archive(ctx, federationIssuerID)
```